A request that returned 200 on Spring Boot 2.6 returned 400 on 3.3, a change confirmed by running both versions. It was listed in a delta catalog (what the new version breaks in the code at hand) alongside 59 `javax` imports across 10 files, a monitoring endpoint dropped in Boot 3, and a Hibernate 6 identifier check found to be safe. Because the approved plan named a different first service, the command enforced the plan and the pilot halted at the plan gate. This was the code-modernization plugin for Claude Code working on the seven-service Spring PetClinic.